**Q: I was debugging a script that Claude Code launched and found an `AI_AGENT` variable in its environment. I never set that. Where did it come from?**

Claude Code set it. Beginning with version 2.1.120, released April 28, 2026, Claude Code started setting the `AI_AGENT` environment variable for the subprocesses it launches. The purpose given for the change was attribution: with the variable present, the `gh` command-line tool can attribute its traffic to Claude Code. A script or command started by Claude Code on that version is a subprocess, which explains why the variable showed up without any action from you. Running `claude --version` confirms whether you are on 2.1.120 or later.